**Q: I assume each of our technicians has to install the Techpool plugin for Claude themselves. Is that right?**

No, not according to the plugin's Claude marketplace listing. The listing for Techpool, the plugin that brings Techpool field service operations into Claude, puts it this way: "Your admin installs it once; every tech has it." In other words, the installation is a single step carried out by the company's admin, and after that step every technician has the plugin. As the listing describes the setup, technicians do not each repeat the installation.